**Telling a manual disable from an automatic one in the Claude API**

Four reasons can explain why a Claude API telemetry destination (a registered OpenTelemetry destination) is disabled. Three of them mark an automatic disable by the API: `sustained_failure`, `invalid_address`, and `redirect`. The remaining one, `caller`, means that a caller disabled the destination. Reading the value thus shows who acted and, if it was the API, why. The type that holds these four reasons is `TelemetryDestinationDisabledReason`.